**Q: As far as I know, the Java SDK can't create or rename Claude Tag Bundles. Is that still the case?**

That information is out of date. Version 3.27.0 of the Anthropic Java SDK, released on 2026-12-22, added support for creating and renaming Claude Tag Bundles. The same release added support for Claude Tag Bundle credentials and domains.

An earlier release covered repositories: version 3.22.0 (2026-12-14) added read-only repositories to Claude Tag Bundles. In practice, 3.22.0 is the version that brought read-only repositories, while creating, renaming, credentials and domains all need 3.27.0 or later. If your project is pinned somewhere between those two versions, upgrade to get the newer operations.